**A rewritten tool call is refused in auto mode**

Priya maintains build tooling, and her script adjusts Claude Code's tool calls just before they run. Since she switched to auto mode, some adjusted calls get refused.

Her script is a `PreToolUse` hook, a handler that runs before a tool call executes. It returns new input but no decision:

```json
{
  "hookSpecificOutput": {
    "hookEventName": "PreToolUse",
    "updatedInput": { "field_to_modify": "new value" }
  }
}
```

In auto mode, a server-side classifier reviews calls. When a hook returns `updatedInput` with no `permissionDecision`, Claude Code can deny the call if that review hasn't covered the changed input.

Priya can confirm the cause from the message. In interactive terminal sessions and VS Code sessions on a direct connection to the Anthropic API, the denial includes this text:

```text
a hook changed this call's input after auto mode reviewed it
```